`runs/<timestamp>/` is the directory where the agent in Anthropic's computer-use-best-practices quickstart (claude-quickstarts repository) records a session. Everything the macOS agent sends or receives is written there in two forms: a JSONL transcript and the JPEG screenshots. These files allow the run to be replayed later in the quickstart's trajectory viewer, a browser page that renders a recorded run as a chat transcript.